**Q: My cleanup job retried a Claude Tag channel removal that had already gone through and got a 404. I assume that's expected and not a bug?**

That's expected. With Remove Slack Channel in Anthropic's beta API (`DELETE /v1/organizations/claude_tag/slack_channels/{id}`), the channel's identifier returns 404 as soon as the request returns, so a repeated removal returns 404 too. This holds even though sessions, transcripts, memory, routines and published artifacts are deleted afterward in the background. Your job should also be ready for 400 responses. Removal returns 400 for a group direct message, and it returns 400 for a channel that holds configuration this API does not manage.